**Design note: what our service controls in a Claude API trace**

*Context.* Our order service calls the Messages API with a W3C `traceparent` header and samples only some requests. The Claude API sends its own OpenTelemetry spans to a destination, our registered OTLP endpoint. This note records which settings affect what we see, so that gaps can be explained.

*Workspace coverage.* API spans require an enabled destination that covers the workspace making the request. A newly covered workspace can take up to a minute to produce visible spans, so our missing-span alert waits longer than that after a coverage change.

*Sampling.* Our header's sampled flag affects the API too. For a request with the flag off, the API emits no span, even in a covered workspace. Unsampled requests are therefore expected gaps and are excluded from the alert.

*Downstream MCP servers.* Our inventory server is reached through the Messages API's MCP connector. The API sends it a `traceparent` in `params._meta` if either condition holds: our request has a `traceparent` header, or a destination receives the request's spans. We always send the header, so the server gets the value. With sampling off, the API still sends it and keeps the flag, which lets the server decide whether to record spans.

*Span content.* The destination is set to **Full content**. Whether prompts and responses appear isn't decided by that setting alone. If spans ever arrive without them, the thing to check is whether the organization has a HIPAA or FERPA data-handling restriction with Anthropic.